Refusals and fallback, meaning requests declined by safety classifiers and retries on another model, apply to twelve Claude models: `claude-fable-5-2`, `claude-mythos-5-2`, `claude-fable-5-1`, `claude-mythos-5-1`, `claude-fable-5`, `claude-mythos-5`, `claude-opus-5-6`, `claude-opus-5-5`, `claude-opus-5`, `claude-sonnet-5-6`, `claude-sonnet-5-5` and `claude-haiku-5-5`. Support is listed as stable on the Claude API, Amazon Bedrock, Amazon Bedrock (bedrock-runtime), Claude Platform on AWS, Claude Models on Google Cloud (both Anthropic managed and Google managed) and Microsoft Foundry. Server-side fallback and client-side fallback, two specific approaches, are in beta.